**User, project and managed settings: who gets Claude Code `env` variables**

Each Claude Code settings file gives the variables in its `env` block a different reach. `~/.claude/settings.json` applies them to you, in all of your projects. `.claude/settings.json` is checked into source control and applies them to everyone who works in that project. Managed settings are deployed by an admin and apply them to everyone in the organization. Choosing the file therefore amounts to choosing the audience.